**GitHub files after exporting Cowork work**

*I exported my Cowork work, and the repo files in my project came along. Are they still tied to GitHub? How do I get the latest versions now?*

They aren't tied to it anymore. For organizations that deploy Claude Desktop with their own model provider and use the GitHub connector, a project's copied repository files travel with an export, but in the new place they are ordinary files. Claude Desktop doesn't ask GitHub about them. The same happens if your organization changes the organization ID that it sets for the app.

To get newer versions, add the repository to the project again. The fresh files arrive beside the earlier copies rather than overwriting them.